A memory's text can be no larger than 100 kB, or 102,400 bytes. Its size can be read without retrieving the text: the figure in UTF-8 bytes is reported whichever `view` is chosen, whereas the UTF-8 text itself is `null` under `view=basic`. In the `items` returned by the Anthropic Terraform provider's `anthropic_beta_memories` data source, the size is `content_size_bytes` and the text is `content`.